**Two Windows shell errors when installing Claude Code**

`The token '&&' is not a valid statement separator` appears when the CMD install command for Claude Code is run in PowerShell. Use the PowerShell command instead:

```powershell
irm https://claude.ai/install.ps1 | iex
```

`'irm' is not recognized as an internal or external command` appears when the PowerShell install command is run in CMD. Use the CMD command instead:

```batch
curl -fsSL https://claude.ai/install.cmd -o install.cmd && install.cmd && del install.cmd
```